Runbook notes for a ferry operator's timetable assistant list one initialization command, with a scribbled question beside it: "Where does the credential go?" The install is a Claude Enterprise MCP tunnel on Docker Compose, and the answer depends on whether setup needs a token.

If it needs none, as with your own certificate authority (CA), run only this:

```bash
docker compose run --rm -T setup
```

If setup does need a token, or a new setup token was issued, use the longer form from the deployment directory and paste the setup token when the prompt appears:

```bash
(
  printf 'Setup token: '; read -rs API_TOKEN; echo
  export API_TOKEN
  docker compose run --rm -T -e API_TOKEN setup </dev/null
)
```

The runbook should also say where and when either form is allowed: only on the first host, never on an added host, and only when a step or fix calls for running setup.